**Q: Why does the social-content-engine skill in Anthropic's Small Business plugin care which image link goes on a scheduled post? A URL that shows the design seems good enough to me.**

Some links don't last. The social-content-engine skill requires every asset URL attached to a staged post to be a permanent export URL, such as the URL of a design exported from Canva. It rules out autofill response thumbnails, the preview images returned in an autofill response. According to the skill, those thumbnails expire in minutes and attach as broken images. Claude is told to check every asset URL for this before staging anything, alongside its checks on scheduled times and on the approved caption.